Tomás is writing a small script to look up the bucket where Anthropic writes his company's inference data. He pastes the plain bucket name into the URL and wonders whether that is what the path expects.

The path expects an ID. In the Claude API's beta Get External Storage endpoint, `GET /v1/organizations/external_storage/{external_storage_id}`, the `external_storage_id` path parameter is a string that starts with `estrg_`. An External Storage is a bucket in the organization's own cloud account, and its ID looks like `estrg_01SDCCSbTxrXDpWc1phhtcfK`:

```
GET /v1/organizations/external_storage/estrg_01SDCCSbTxrXDpWc1phhtcfK
```

There is one exception. Through Claude Platform on AWS, storage whose `provider_config.type` is `aws` is identified by its bucket ARN instead, in the form `arn:<partition>:s3:::<bucket_name>`. Tomás should check which platform his script calls before choosing the ID form.